**The token provider in Okta federation to the Claude API**

A token provider supplies the Okta token that an Anthropic SDK exchanges through Workload Identity Federation. In the Python SDK it is the function passed to `identity_token_provider`. Wherever an SDK's identity-token option accepts a provider, the SDK invokes it every time the Anthropic access token nears expiry. Each invocation should yield a fresh Okta token. A provider should not fetch one token and keep returning it indefinitely.